**Is `null` different from a missing field here?**

*Designing a parser for Security posture events. Should `"review_date": null` and no `review_date` key take separate code paths? And what about extra fields?*

Use one path: in Security posture activities from the Compliance API's Activity Feed, treat a missing key and a `null` value alike. Fields you don't expect should be ignored, and undocumented values of `control`, `action`, or any other field should be passed through, not rejected.

A Python mapper that follows all three rules:

```python
FIELDS = ("control", "action", "status", "previous_status", "review_date")
record = {name: activity.get(name) for name in FIELDS}
```

Missing and `null` both become `None`, extra keys are skipped, and unfamiliar strings survive intact.